`--header` is the `claude mcp add` option that supplies a static token to a Model Context Protocol (MCP) server in Claude Code. It applies to servers that authenticate with a fixed token instead of OAuth. You pass the token at the time you add the server, by including this in the `claude mcp add` command and replacing `<token>` with your own value:

```bash
--header "Authorization: Bearer <token>"
```